June 30, 2027 is the earliest date on which Anthropic could retire the Sonnet model released on June 30, 2026. That model is Claude Sonnet 5, called on the Claude API as `claude-sonnet-5`. The date is a lower bound ("not sooner than") and not a scheduled shutdown. An application built on Claude Sonnet 5 can keep sending requests to it, because the model remains available under the status Active (legacy).